**Q: We're shipping a release of our anthropics/commerce-agents deployment with a new tool and a reworded system prompt. Existing sessions on `claude-sonnet-5-5` should carry on fine since the message history is unchanged, yes?**

Not reliably. The repository's deployment guide warns that the signed thinking of the 5.5 models also covers the system prompt and the tool list, not just the conversation before it. When a release changes either one, start a new session or drop the stored `thinking` blocks, because the API can refuse them otherwise. The same precaution applies in a second case: a conversation that an earlier model compacted and that then returns to a 5.5 model. Your release changes both the prompt and the tools, so the warning applies.